`record_time` is the Gusto tool that the payroll-prep skill in Anthropic's Small Business plugin uses to write a missing punch, a clock-in or clock-out time absent from the record, once the owner fills it in. The skill sets two conditions on the write: Claude may use only times the owner has stated, and it must show them to the owner first.